Getting both the Terraform file and your personalized `terraform` commands takes a visit to the Claude Console, after the Admin API has registered your Google Cloud bucket for customer-owned storage in Enterprise Frontier Safeguards (beta). Confirm that you're in the Anthropic organization that did the registering, open Data retention and choose **Organization** at the top. Next to the bucket, click **Finish setup**. From there you pick **Terraform**, supply your project's ID and download `customer-bucket-setup-gcs.tf` into an empty folder.